The environment key is the only Anthropic credential that a sandbox host runs on in the self-hosted sandbox demos of anthropics/claude-quickstarts, where the host polls a self-hosted environment for sessions. For that reason the API key and auth token are cleared at launch with `unset ANTHROPIC_API_KEY ANTHROPIC_AUTH_TOKEN`. This is intentional, and the runbook says of it: Don't "fix" that. The line appears in `openshell-policy/` and in all four poller demos, `docker/`, `docker-memory/`, `archil/` and `openshell/`, in each one's `start.sh`.